**Worked example: a Cloud Run and Cloud SQL project**

Consider a team whose Google Cloud Platform (GCP) project is defined in Terraform `.tf` files and includes a Cloud Run service and a Cloud SQL database. The team wants to see what a move to Amazon Web Services (AWS) would involve, and uses Migration to AWS, a plugin from the Claude plugin marketplace.

The team points the plugin at the project and enters one of the prompts from the plugin's listing:

```
Migrate my GCP infrastructure to AWS
```

A team concerned with the database could instead write "Migrate Cloud SQL to RDS", and one running GKE could write "Migrate GKE to EKS". "Move off Google Cloud" and "Estimate the cost of moving our Google Cloud setup to AWS" are also suggested prompts.

The plugin analyzes the existing Terraform-defined resources. It works interactively, putting clarifying questions to the team about scope, compliance and budget before it produces any architecture mappings or cost estimates.

In the Design phase, each GCP service is mapped to its AWS equivalent under a re-platform strategy:

| GCP service | AWS equivalent |
|---|---|
| Cloud Run | Fargate |
| Cloud SQL | RDS |

With the mapping in place, the plugin estimates costs using live AWS pricing data. It finishes with a detailed execution plan that covers risk mitigation and rollback strategies.